**New to this. Once I have a temporary token for Claude Platform on AWS, where does it go in the Python SDK? Is there a special parameter?**

There is no special parameter. A short-term API key, meaning a time-limited token generated from your AWS credentials, goes to the client exactly as a key generated in the AWS Console would: through `api_key`. In Python, AWS's token-generator library supplies `TokenGenerator`, and the Anthropic SDK supplies `AnthropicAWS`, the beta client for Claude Platform on AWS:

```python
from token_generator_for_aws_external_anthropic import TokenGenerator
from anthropic import AnthropicAWS

token = TokenGenerator(region="us-west-2").get_token()

client = AnthropicAWS(api_key=token, aws_region="us-west-2")
```

`get_token()` returns the token, and the client sends whatever you pass as `api_key` in an `Authorization: Bearer` header.